Dispatchers at a moving company complain that quotes are sometimes slow. The backend developer has her own records of the "build_quote" step, SDK records of each Claude call, and API-side records, but she lines them up manually and wants one connected picture.

OpenTelemetry tracing on Claude Platform links these through nesting. A span is a timed record of one operation, and spans can contain other spans. When the Anthropic TypeScript SDK is called from inside one of the application's own spans, three levels result: her span contains the SDK span, and the SDK span contains the Claude API span.

```typescript
const tracer = trace.getTracer("my-service");

await tracer.startActiveSpan("build_quote", async (span) => {
  try {
    await client.messages.create({
      model: "claude-opus-5-6",
      max_tokens: 1024,
      messages: [{ role: "user", content: "Draft a quote for a two-bedroom move" }],
    });
  } finally {
    span.end();
  }
});
```

This assumes that a tracer provider, context manager and propagator are already registered.